**A bare Messages request already thinks on Claude Opus 5**

Send Claude Opus 5 nothing more than `model`, `max_tokens` and `messages`, and the model still thinks, since extended thinking is on by default there. The same minimal body sent to Claude Opus 4.8 or Claude Opus 4.7 gets no thinking at all. What Opus 5 applies in the absence of any instruction is adaptive thinking, the mode whose explicit form in the Messages API is:

```json
"thinking": {"type": "adaptive"}
```

Adding that line to an Opus 5 request changes nothing.